A trivia-app studio's runbook for handing over a Claude project area says to take the new owner out and put them back in with higher access. Wen wants to cut that to a single step.

Claude Platform's Admin API changes an existing workspace member's role directly. In the Python SDK:

```python
client = anthropic.Anthropic()

member = client.organization.workspaces.members.update(
    "user_01WxYzAbCdEfGhJkMnPqRsTu",
    workspace_id="wrkspc_01JwQvzr7rXLA5AGx3HKfFUJ",
    workspace_role="workspace_admin",
)

print(f"workspace_role: {member.workspace_role}")
```

Argument order deserves care. `members.update` takes the user ID positionally and the workspace as the `workspace_id` keyword. `members.add` is the other way round: the workspace ID is positional and `user_id` is a keyword. Editing an `add` call by changing only the method name leaves the IDs in the wrong places. The call needs Admin API credentials, such as an access token with the `org:admin` scope in `ANTHROPIC_AUTH_TOKEN` with `ANTHROPIC_API_KEY` unset.